Developers adding the advisor tool to a Claude API call in C# work on the beta side of the Anthropic SDK. The SDK has two message paths, `client.Messages.*` for non-beta types and `client.Beta.Messages.*` for beta types, and this tool belongs on the second. With `using Anthropic.Models.Beta.Messages;` in place, the class that defines the tool is `BetaAdvisorTool20260301`.